**Throwing out an entire change in Claude Code**

Sometimes a review shows that everything Claude Code did for a request is wrong, and you want both the code and the conversation put back. With the prompt empty, press Esc twice. Select the prompt that led to the bad change, and take the option labeled "Restore code and conversation". Expect some leftovers: a file touched solely by a shell command Claude ran, a package install for instance, stays as it is. The slash command that does the same job as the double Esc is `/rewind`.